**Q: I learn best from concrete cases. What would a team of peer agents actually do on a real-sounding business task?**

A: Anthropic's "Building Effective AI Agents" guide offers a hypothetical case: a strategic consulting firm gathering competitive intelligence with a collaborative multi-agent system. After a client requests an analysis, pricing, product, marketing, financial, social media and strategic intelligence agents divide monitoring duties to avoid duplication. They share findings in real time; pricing agents, for instance, alert product agents about feature-price correlations. All agents then cross-reference their discoveries to identify contradictions and validate findings, and they synthesize insights together. A report agent writes the final competitive landscape analysis, which is delivered to the client.